When a user supplies a project name, an acronym, another known term or a quoted phrase, or leans on filters such as `from:`, `in:` and `after:`, Anthropic's enterprise-search plugin prefers keyword search. The preference flips to semantic search, phrased in natural language, when the question is conceptual, when nobody knows the exact keywords, or when the query is exploratory. Both sets of preferences are written into the plugin's search-strategy skill, in the step that generates sub-queries for each available source.